A newsroom's headline-suggestion tool was supposed to stop using its old API key. The developer configured sign-in through the company's identity provider and redeployed. Requests succeed, but they still authenticate with the key, which remains in the container's environment.

The Anthropic SDK chooses credentials by precedence, and both `ANTHROPIC_API_KEY` and `ANTHROPIC_AUTH_TOKEN` rank above Workload Identity Federation, the feature that exchanges an identity provider's JWT for a short-lived Anthropic token. When either variable is set, the SDK uses it and does not federate.

Unsetting the key or token variable lets federation take effect:

```bash
unset ANTHROPIC_API_KEY
unset ANTHROPIC_AUTH_TOKEN
```

For the newsroom tool, this means removing the leftover variable from the environment in which the SDK runs. Blanking it is not a substitute, since an empty value can still win its precedence slot.